Amara administers a Claude Tag bundle whose AWS credential has path limits. She assumes those limits also stop a session from copying a file out of another folder or deleting many objects in one request.

They don't. A Claude Tag bundle's path limits don't check the object that an S3 copy reads, and they don't check the objects that a batch delete removes.

The self-hosted Agent Proxy, which signs these requests as its own AWS identity, has blocks for dangerous cloud calls, and the `storage` type refuses S3 copies and batch deletes. Blocks are set with the `SELF_HOSTED_AGENT_PROXY_BLOCK_DANGEROUS_CLOUD_CALLS` environment variable, which takes `all` or a list of types, so Amara turns on `storage` there. The blocks are off by default and best effort, so she still grants S3 access per bucket and prefix in the identity's permissions.